**`ANTHROPIC_BASE_URL` for gateways that convert Bedrock streams**

`ANTHROPIC_BASE_URL` connects Claude Code to an LLM gateway. Use it in place of `CLAUDE_CODE_USE_BEDROCK` when a gateway converts the Amazon Bedrock stream to server-sent events, because such a gateway is no longer serving the Amazon Bedrock API. One condition applies: the gateway must also accept Anthropic Messages API requests.

```bash
export ANTHROPIC_BASE_URL=https://your-gateway.example.com
```